"If we log our Claude prompts and completions on Amazon Bedrock, can AWS or Anthropic read them as a result?" No. Switching logging on grants no access to your content to either company. The feature that does this logging for users of the `bedrock-runtime` endpoint belongs to Bedrock itself and is called the invocation logging service.